**Only two tabs showing after the first eval run**

A user who builds the report immediately after measuring the unmodified Claude-powered app will find Evals and Transcripts in the full viewer and nothing more. This is expected behavior, and running the full or lite report builder at that point is fine. A flow directory holding only `baseline/`, or still lacking `_state.json`, counts as one variant with nothing to compare against. When hill-climbing produces a second variant, the hidden Summary tab becomes visible.